A research IT administrator supports a team with two Windows desktops, several MacBooks and one Linux workstation. A scientist has asked which machine she can use to estimate a trial's chance of success, and what has to be set up first.

For the Clinical Trial Forecast skill from Anthropic's anthropics/life-sciences repository, the Linux workstation is the match. The skill needs Claude Science on Linux. macOS is untested, and Windows is not supported.

Two more requirements apply. Delegation must be turned on in Claude Science's session settings menu. Python 3 must be available with numpy, scipy and pandas, which the skill's model step needs. The skill installs nothing, so the administrator has to provide those three packages before the scientist starts a run.